A solo developer has a pre-commit review script that makes one call to Claude Opus 4.8 and prints the result. He wants no second pass and no style complaints, so he wrote "only mention important problems." Now bugs he cares about go unreported.

The weak point is the word "important," a qualitative term that leaves the bar undefined. Claude Opus 4.8 might find a bug and omit it after deciding it sits below the bar. For self-filtering in a single pass, where the model both finds issues and picks which to report, the prompt should give a concrete threshold:

```text
report any bugs that could cause incorrect behavior, a test failure, or a misleading result; only omit nits like pure style or naming preferences.
```

This wording names what qualifies and limits what may be dropped.